Changing Claude's instructions partway through a conversation need not cost the reasoning so far. Re-rendering the top-level `system` prompt is an edit under preserved thinking, the Claude API check on models such as Claude Fable 5.2 that matches each thinking block's signature to the preceding conversation. An equally strong route exists that breaks nothing: append the new instruction as a message with `role: "system"`. It speaks with the authority of the system prompt, and it becomes part of what subsequent thinking blocks are verified against.